To see which project tag keys an organization has, a caller of the Claude API sends a GET request to the path below. The keys come back newest first, so the most recent tag key leads the list and older ones follow it. In the beta organization reference, under Apps, this operation is named List Project Tag Keys.

```
GET /v1/organizations/apps/project_tag_keys
```